**How many steps does it take to mount a file in a new agent session from Go?**

Two: one upload and one reference. In Claude Managed Agents, the session creation parameters point to an uploaded file by its ID, so the upload has to happen beforehand. With the Anthropic Go SDK's beta namespace, `client.Beta.Files.Upload` performs the upload and hands back `file.ID`. You then list that ID under `Resources` in the `anthropic.BetaSessionNewParams` given to `client.Beta.Sessions.New`.

```go
// Step 1: upload
file, err := client.Beta.Files.Upload(ctx, anthropic.BetaFileUploadParams{File: csvFile})
if err != nil {
    panic(err)
}

// Step 2: this slice becomes Resources in anthropic.BetaSessionNewParams
resources := []anthropic.BetaSessionNewParamsResourceUnion{{
    OfFile: &anthropic.BetaManagedAgentsFileResourceParams{
        FileID:    file.ID,
        MountPath: anthropic.String("/data.csv"),
    },
}}
```